A deal paralegal is tired of copying documents out of Box by hand for Anthropic's corporate-legal plugin and wants them fetched for her.

When a connector shows as not connected, the plugin's cold-start-interview skill tells Claude to explain how to connect it, and its example phrasing uses Box. The steps depend on the product. In Claude Cowork, she goes to Settings → Connectors → Add → Box → sign in. In Claude Code, she adds the Box MCP to her config or adds it via `/mcp`.

The plugin works without Box, in which case she pastes documents instead of pulling them. Connecting it makes document pulls automatic. If she connects Box after setup, she re-runs `/corporate-legal:cold-start-interview --check-integrations`, which reports ✓ only when a test call succeeds.